Anthropic support and the Anthropic sales team handle different problems that an organization admin can hit when enabling HIPAA readiness for the Claude API in the Claude Console. Support (https://support.claude.com), or your account team, is the contact when the **Enable** button on the **HIPAA compliance** card is disabled. Sales (https://claude.com/contact-sales) is the contact when the card is missing, unless it is hidden because your company confirmed that the organization doesn't process protected health information (PHI). On the sales route, Anthropic executes the Business Associate Agreement (BAA) and enables HIPAA readiness.